**`$.model.stream` and `$.model.complete`**

`$.model.stream` gives a mod (plugin code that extends Claude Code) a model completion read piece by piece as it is written. Claude Code 2.1.333 added it on November 30, 2026. The same release added two options to `$.model.complete`: `schema` for JSON replies and `thinking` for extended thinking. Results of that call also began naming the model that answered.